# Worked example: changing model, effort, and fast mode mid-turn in Claude Code

Dana has asked Claude Code to refactor a module, and Claude is in the middle of a long turn with many tool calls. Most commands sent now would wait in the queue until the turn ends. `/model`, `/effort`, and `/fast` are among the exceptions that Claude Code runs as soon as they are sent, but each takes hold at a different point.

**She sends `/model`.** This command changes the model. Claude Code may show a cache warning, and if it does, she has to confirm it. From then on, the next request Claude Code makes in this same turn uses the new model.

**She sends `/effort`.** This command changes the effort level, and the next message she sends runs at the new level. Dana wants it for the refactor already under way, so while Claude is running tool calls she types "keep the public function names unchanged" and presses `Enter`. A message queued during tool calls is passed to Claude once those calls finish, within the same turn, and this starts the new effort level in the running turn.

**She sends `/fast`.** This command changes fast mode. The speed changes by her next turn, and it can change sooner when she is turning fast mode off. If turning fast mode on also switches her model, Claude Code uses that new model from its next request in the running turn.

| Command | When the change applies |
| :- | :- |
| `/model` | Next request in the current turn, after any cache warning is confirmed |
| `/effort` | Next message sent, including one queued during tool calls |
| `/fast` | By the next turn, possibly sooner when turning it off |